Signing in, taking courses, and earning completion badges in Claude Academy all keep working for a Team or Enterprise organization's users whether or not Claude is enabled there. What users lose when Claude is disabled is the set of five features named Ask Claude, Chat with Claude, Visualize, Quiz me, and Knowledge checks. That state results from the organization's Claude in Academy setting being switched off.